**Q: I'm new to the anthropics/riv2025-long-horizon-coding-agent-demo repo. How does the Canopy build plan describe testing the finished app?**

The file prompts/canopy/BUILD_PLAN.md specifies Canopy, a JIRA-like project management app, and includes a `final_integration_test` element with 12 numbered end-to-end test scenarios. Every scenario has a short description and a numbered list of steps, mixing user actions such as "Save project" with checks that begin with "Verify". The data is made up for the tests: a project called "My First Project" with key "MFP", for instance, or a story named "Implement checkout flow". The repository was built for the AWS re:Invent 2025 demo and is now archived, so it is no longer maintained and is provided as-is for reference.